Marisol, a backend developer, runs Code sessions in Claude Desktop on her Mac. Her company's configuration fences shell commands inside a sandbox, so she expected Claude to run them without interruption. Instead it keeps stopping to ask her before running them.

This is expected behavior. In **Manual** and **Accept edits** modes, many sandboxed shell commands ask the user for approval first, because they go through Claude Code's regular permission flow. The sandbox limits where a command can reach: `allowedEgressHosts` produces a network sandbox and `allowedWorkspaceFolders` produces a filesystem sandbox. Those limits don't remove the approval step.

Marisol can keep approving commands as they come up. The setting that reduces the prompts is Claude Code's `sandbox.autoAllowBashIfSandboxed`. It is off by default, and when it's `true`, most sandboxed commands run without asking.